**A nonprofit's grant tool needs slides, spreadsheets and documents**

A developer is building a grant-reporting tool for small nonprofits. Users want a budget spreadsheet, a narrative document, a board presentation and a PDF for the funder. He had planned to write his own instructions for each of the four file formats.

Anthropic already provides pre-built Agent Skills for these common document tasks: PowerPoint, Excel, Word and PDF. An Agent Skill is a package of instructions and resources that Claude uses automatically when it is relevant to a request. The pre-built ones are available on claude.ai, the Claude API and some cloud platforms.

To use them from the Messages API, he lists each Skill's `type` and `skill_id` in `container.skills` and includes the code execution tool, whose container the Skills run in. A quickstart tutorial covers getting started with these four Skills in the API.